`inferenceGatewayAutoModeServerChecks` (Server-side Auto mode checks) is the Claude Desktop on 3P gateway key that lets the inference provider check risky actions. When it is off, Manual shell commands in the Claude tab receive no check at all. Other risky actions are reviewed by a built-in check, which lasts until Anthropic ends it. From that point the apps ignore the off value for those other actions, and off will cover only shell commands outside Auto mode.